`fallbacks` is a parameter of a `/v1/messages` request in the Claude API's beta Messages reference, where its type is `BetaFallbacksParam`. It turns on an opt-in, server-side retry: when the requested model declines for policy reasons, the request is retried on one or more substitute models. The parameter takes one of two forms, an array of `BetaFallbackParam` entries or the string `"default"`.

```
BetaFallbacksParam = array of BetaFallbackParam or "default"
```